**Q: Will Claude warn me if I run out of usage or paste in something too long, or does it fail without saying anything?**

Claude tells you in both cases. In the Claude apps, you get a notification when you've reached your usage limit, and you also get one when your prompt, the message you send, exceeds the available context window. The two notices concern different things. The usage limit is about how much you've used Claude; on the free plan, it's a session-based limit that resets every five hours. The context window notice is about length. The Claude Help Center article "How do usage and length limits work?" explains both kinds of limits further.